Each night, a housekeeping script in a travel-booking agent's sandbox checks on a session and then removes a memory store that is no longer needed. The check succeeds and the removal fails, though both use the team's own key.

The agent runs on Claude Managed Agents (beta) in a cloud sandbox with `limited` networking, where the Claude API treats these two calls differently:

| Call from the sandbox | Key from the session's organization | Key from another organization |
| --- | --- | --- |
| Delete a memory store | Fails | Fails |
| Read a session | Not affected | Fails |

The session's organization is the one that runs the session, and the team's key belongs to it, so the read is not affected. Deleting a memory store fails with either kind of key. The team moves the delete call out of the sandbox and can leave the read in place.